**A sample success response for Delete Skill**

*I'm writing unit tests for a client and need to mock a successful Skill deletion on the Claude API. What status code and JSON should the mock return?*

Have it return HTTP status 200 with a JSON body like this one, which is what a successful call to the Claude API's Delete Skill endpoint (`DELETE /v1/skills/{skill_id}`) produces:

```json
{
  "id": "skill_01JAbcdefghijklmnopqrstuvw",
  "skill_id": "skill_01JAbcdefghijklmnopqrstuvw",
  "type": "skill_deleted"
}
```

Keep `id` and `skill_id` identical in the mock, because they always have the same value. Write your assertions against `skill_id`, as `id` is deprecated. The `type` field is always `"skill_deleted"` for Skills. Avoid tests that depend on the shape of the ID, whose format and length may change over time.